**Compaction config for the Messages API in Python, as in the Cookbook's agentic search harness. What's the shape?**

The harness, published June 25, 2026 and running `claude-sonnet-5-5`, passes a `context_management` object with one edit of type `compact_20260112`:

```python
CONTEXT_MANAGEMENT = {
    "edits": [
        {
            "type": "compact_20260112",
            "trigger": {"type": "input_tokens", "value": 200_000},
            "instructions": COMPACT_INSTRUCTIONS,
        }
    ]
}
```

`trigger` is the input-token threshold at which the server summarizes the conversation history, here 200,000 tokens. `instructions` takes a string, your own summarization prompt, stored in this case in `COMPACT_INSTRUCTIONS`. The feature is in beta, so the request lists `"compact-2026-01-12"` in `betas` and goes through `client.beta.messages.stream`. The harness needs `anthropic` 0.111.0 or later.